How long has a recipient had a share of a member's plugin? The shares list in the Claude Enterprise Plugins API cannot always answer that, because the time it reports moves forward whenever the plugin's owner changes the share in claude.ai. For a share that was never changed, the value is the original grant time. For a changed one, it is the time of the change. The list runs from latest to earliest on this same timestamp, which each `plugin_share` object carries as `granted_at`.